**Q: My manager asked how much our engineers use Claude Code, and then added "and how people use Claude generally" for our Claude Enterprise setup. What do I call to get that data?**

Both questions belong to the Analytics APIs. They report either Claude Code use or how people use Claude in Claude Enterprise, the kind of organization meant for Claude apps such as claude.ai. The engineers' Claude Code numbers fall under the first kind of report, and the broader picture of Enterprise use falls under the second.

As with other organization management from code, get the credential first: an Admin API key or token. If your manager only wants to look at Claude Enterprise use on screen, the Analytics dashboard in claude.ai shows how people use Claude.